**Porting prompts from Claude Opus 4.8 to Claude Opus 5. Which quality-control phrases should I strip?**

Remove the ones that tell the model to check itself. Examples:

- "double-check your answer"
- "re-verify before responding"
- "include a final verification step for any non-trivial task"
- "use a subagent to verify"

Claude Opus 5 already verifies its work and catches and fixes its own mistakes without being asked. Instructions like these compound with that built-in behavior, so the model over-verifies: you pay for more tokens and the results do not improve. Taking the lines out cuts that waste with no loss in quality. Beyond these, Claude Opus 5 generally performs well on existing Claude Opus 4.8 prompts.